**I'm scoping the work for adopting Enterprise Frontier Safeguards. What does our side end up owning?**

Plan for two responsibilities, because Enterprise Frontier Safeguards (EFS), the beta Zero Data Retention offering for Claude's most capable models, includes both.

The first is customer-owned storage. You provide a bucket, and it receives your Sealed Safety Data, meaning prompts, responses, and model reasoning encrypted in Anthropic's format.

The second is review work. Automated safety monitoring flags cases, called Safety Cases, and under EFS your own team reviews them. Anthropic Human Review is always off with EFS, so those cases are handled by people at your organization and not by reviewers at Anthropic. Your scope therefore needs both a bucket and people assigned to review.